To guard against sandbox escapes and tampering with configuration, some sensitive paths stay write-protected no matter what the write allowlist says. Setting `allowWrite: ["."]` opens the current directory, yet both `.bashrc` and a git hook reject writes with "Operation not permitted", and nothing has to be listed in `denyWrite` for that:

```bash
$ srt 'echo "bad" > .git/hooks/pre-commit'
/bin/bash: .git/hooks/pre-commit: Operation not permitted
```

Anthropic Sandbox Runtime (srt) calls this defense-in-depth layer its mandatory deny paths.